**Q: If our legal research tool finds almost nothing, won't the employment-legal worker-classification skill just fall back on a web search automatically?**

No. Anthropic's skill has a "no silent supplement" rule. When the configured legal research tool returns few or no results for a jurisdiction-and-purpose combination, Claude is to report what was found and stop. It must not fill the gap from web search or model knowledge without asking.

Claude instead offers four options: broaden the search query, try a different research tool, search the web, or flag the point as unverified and stop. Web results are tagged `[web search — verify]` and should be checked against a primary source before anyone relies on them. The rule exists because a lawyer decides whether to accept lower-confidence sources.